**How do I turn on the feature that lets Claude finish a long response in a second request? Is there a header?**

Yes. The feature is called Resumable Messages: one assistant turn can continue across several Messages API requests, using a resumption token that the API returns when it pauses the turn. It is in beta, so your requests need this beta header:

```
anthropic-beta: resumption-2026-10-08
```

Beta headers are how Claude Platform gives access to experimental features and new model capabilities before those become part of the standard API. For Resumable Messages, `resumption-2026-10-08` is the one required value. The request that enables the feature also carries `resumption` of type `enabled`, alongside your user message.